**Telling Claude Code which known model sits behind a renamed ID**

Suppose a gateway serves Opus 4.8 under its own label, `my-gateway-opus`. Claude Code doesn't recognize the label, so it assumes a context window that may differ from the real one and auto-compacts to fit it. There are two ways to link the label to the known model. One is to put your ID in a `modelPicker` row and set `behavesAs` to that model. The other is to map the Anthropic model ID to your ID, as in `"claude-opus-4-8": "my-gateway-opus"`, inside the `modelOverrides` setting.